Never log it, never place it in an image or on a shared volume, and hand it to no sandbox except the one serving its session. Those rules govern a credential that can arrive with each work item claimed by a self-hosted worker in Claude Managed Agents (beta). The credential belongs to a single session and substitutes for the environment service key. Its name on the work item is `secret`, or `Secret` for developers working in C# and Go.